**How frontmatter `name` maps to `displayName`**

The `name` in the frontmatter of a top-level `SKILL.md` becomes the manifest's `displayName` when the Claude Enterprise Plugins API merges that file into a plugin manifest. The merge happens only if the frontmatter declares plugin components under a manifest key such as `commands`. Only the first 64 characters of that `name` are kept. A `description` that the manifest takes from the same `SKILL.md` keeps its first 500 characters. Where `plugin.json` already sets either field, its value stands.